A TypeScript instructor working on a Mac wants a code generator to touch only the `.ts` files of a sample project, at any depth, without her listing each one.

On macOS, filesystem paths in Anthropic Sandbox Runtime (srt) accept git-style glob patterns, wildcards similar to `.gitignore` syntax. A `*` matches any characters except `/`, so `*.ts` matches `foo.ts` but not `foo/bar.ts`. A `**` matches any characters including `/`, which lets a pattern cross directories. A `?` stands for one character other than `/`, as when `file?.txt` matches `file1.txt`. Brackets such as `[abc]` match any character in the set, so `file[0-9].txt` matches `file3.txt`. Since she needs subdirectories, she uses `**`:

```json
{
  "filesystem": {
    "allowWrite": ["src/**/*.ts"]
  }
}
```

This allows writes to all `.ts` files in `src/` and its subdirectories. It is a macOS setting; on Linux, `allowWrite` takes literal paths.